# Narrowing Four Claude Models to One by Elimination

Picking among Claude Fable 5.2, Claude Opus 5.6, Claude Sonnet 5.6 and Claude Haiku 5.5 can be done as a series of cuts. The example is an assistant that helps analysts discuss charts and reports.

**Cut 1: inputs and outputs.** The assistant must read chart images, call tools and reply in several languages. No model drops out, because text and image input, text output, tool use and multilingual capabilities are common to every current Claude model.

**Cut 2: how recent the knowledge is.** The analysts prefer the newest background knowledge. The measure is the reliable knowledge cutoff, the date through which a model's knowledge is most extensive and reliable. It is October 2026 for Opus 5.6 and Sonnet 5.6, and June 2026 for Fable 5.2 and Haiku 5.5. The training data cutoff, which covers the broader range of data used, lands in the same month for each model. Opus 5.6 and Sonnet 5.6 remain.

**Cut 3: responsiveness.** Sonnet 5.6 is rated Fast and billed as the best combination of speed and intelligence. Opus 5.6 is Moderate, like Fable 5.2. The Fastest rating goes to Haiku 5.5, built for high-volume classification, extraction and routing. Since the ratings are relative, real latency still varies with prompt length, output length and thinking effort.

**If doubt remains,** Opus 5.6 is the recommended start for most workloads. Its effort parameter, which steers how much the model thinks, defaults to `medium` on the Claude API. Fable 5.2 comes back into play when evals on Opus 5.6 at higher effort still fall short, or when the work calls for demanding reasoning or long-horizon agentic tasks. Before choosing Opus 5.6 or Fable 5.2, organizations on zero data retention should review the data retention requirements.